A training coordinator set up her new computer in a hurry and copied her chats and projects over from the browser version of Claude. Now she also wants the work from the desktop app on her old machine, and she worries about ending up with two of every project.

Claude Desktop connected to Claude for Government lets her use both imports. The Web import brings what was in Claude for Government Web, and the zip file import brings the data she exported from Claude Desktop on the old computer. Because the Web import already ran on the new computer, Claude Desktop lists the projects that are in both. She selects Merge into existing, and each project appears once. The zip file move is an optional feature, available only if her organization allows it.